**Give me the checklist: what can stop a Claude Managed Agents session from reaching a website?**

Check three layers for the `web_search` and `web_fetch` tools.

1. **Organization settings.** The web search and web fetch settings on the Capabilities page of the Claude Console can disable a tool or restrict its domains, and they apply inside sessions.
2. **Environment networking.** A cloud environment applies its `allowed_hosts` list to both tools, but only when it uses `limited` networking. Self-hosted environments and `unrestricted` networking add no limit.
3. **Agent configuration.** The `web_search` and `web_fetch` entries in the agent toolset can each carry an `allowed_domains` or a `blocked_domains` list.

The per-tool lists narrow access further, so a site has to clear every layer that is active for the session. Managed Agents uses the beta header `managed-agents-2026-04-01`.